`completion/complete` is a Model Context Protocol (MCP) request that a client sends to a server to ask for completion options for an argument. In schema version 2026-07-28 its type is `CompleteRequest`, and all four fields are required: `jsonrpc` set to `"2.0"`, an `id` of type `RequestId`, `method` set to `"completion/complete"`, and `params` of type `CompleteRequestParams`.

```ts
interface CompleteRequest {
  jsonrpc: "2.0";
  id: RequestId;
  method: "completion/complete";
  params: CompleteRequestParams;
}
```